Limiting how often an executor such as Sonnet or Haiku consults Opus in one Messages API request takes a single field in the tool entry:

```python
"max_uses": 3,
```

That value allows at most three advisor calls in the request. For tracking spend per tier, developers can read the usage block, where the advisor's tokens appear separately. Anthropic presented these two mechanisms on April 9, 2026 as the built-in cost controls of the Claude Platform's advisor tool, then in beta.